**Q: `/login` refuses my cloud gateway sign-in on one machine. Could a managed setting cause that in Claude Code?**

Yes, check `gatewayInternalNetworks`. When that key holds an invalid value and the value comes from the highest managed source on the machine, `/login` refuses new cloud gateway sign-ins there until the value is fixed. A managed source is one of the ways an organization delivers policy, such as a `managed-settings.json` file, an MDM policy, or server-managed settings.

To diagnose it, run `/status` in the Claude Code CLI and read the `Setting sources` line to see which managed source was selected, then run `claude doctor` to list invalid entries by source and field. Your administrator needs to correct the value.